A color theme kept in `~/.claude/themes/` or supplied by a plugin can take the place of Claude Code's built-in themes. You point to it with a string that has the `custom:` prefix, written either as `"custom:<slug>"` or, with a plugin's name included, as `"custom:<plugin-name>:<slug>"`. That string becomes the value of the `theme` key in a user, project, local, or managed settings file, with the placeholders filled in:

```json
{"theme": "custom:<plugin-name>:<slug>"}
```